# Troubleshooting: an RBAC Group rename does not go through

**Applies to:** Update RBAC Group (`POST /v1/organizations/rbac_groups/{rbac_group_id}`), a beta organization endpoint of the Claude API that changes the name of an RBAC (role-based access control) Group.

**Symptom:** The request returns an error and not the updated group.

### Check the error code first

The endpoint-specific error code is in the response body at `error.details.error_code`. For Update RBAC Group, that code is `sandbox_egress_restricted`, which arrives with HTTP status 403. It is not the only possible failure, because the endpoint can also return the Claude API's general HTTP errors, as any method can. Record both the status and the body before moving on.

### Check the organization's plan

Only Claude Enterprise organizations can use the RBAC Groups API. An organization on any other plan has no access to this endpoint, and no change to the request will alter that.

### Check where the group came from

Look at the group's source type. The value `"scim"` marks a group provisioned by an identity provider, and such a group cannot be modified via the API. Update RBAC Group therefore cannot rename it, whatever name is sent.

### Check the length of the name

The body has a single parameter, `name`, typed as an optional string or null. A string must contain at least 1 character and at most 255. An empty string falls outside that range, which is easy to miss when the name is built from an unset variable:

```json
{
  "name": ""
}
```

Replace it with a value inside the limits, such as `"Engineering"`.